**Authentication in the Delete a Memory Store examples, by platform**

Delete a Memory Store, a beta endpoint whose deletion can't be undone, authenticates differently in Anthropic's example request for each platform. The Claude API example sends `Authorization: Bearer $ANTHROPIC_API_KEY`. The Claude Platform on AWS example signs the request with AWS SigV4 and adds the `x-amz-security-token` and `anthropic-workspace-id` headers. The Google Cloud (Anthropic managed) example sends a bearer token from `gcloud auth application-default print-access-token` and places the project and workspace ID in the URL path.